A backend developer has let Claude Code work on her service for an hour and wants to see everything that changed but is not yet committed, without leaving the conversation. She types `/diff`. A pane opens beside the transcript with one row per changed file and every file's hunks (the blocks of added and removed lines) beneath. Typing `/diff` again closes it. Each toggle leaves a line in the transcript, either `Diff panel shown` or `Diff panel hidden`.

The command comes from `diff`, a mod built into Claude Code. A mod is a Claude Code plugin whose behaviour lives in a hooks module. The source of this one is published in the anthropics/claude-code GitHub repository under `mods/diff`, so she can read how the pane works.